Anthropic's AI-native SDLC playbook, a guide to rebuilding the software development lifecycle (SDLC) around AI, uses security as its example of a bottleneck. Security teams are sized for human output, it says, so when agents multiply the amount of code, one of two things happens: the review queue builds up, or code ships under-reviewed. According to the playbook, a regulated organization can't accept either outcome, which means its security and policy checks have to keep pace with the agents.